The Primary Owner role in a Claude for Government organization became something that tenant administrators can grant and remove in release 2026.09.29.1. The ability was added with one condition: it covers an organization that doesn't manage its own billing account. For such an organization, a tenant administrator can both give the role and take it away.